The `agent` field on a Claude Managed Agents (beta) session create request determines which version of the agent the session runs, since agents are versioned resources. A plain ID string selects the latest version. An object selects the version it names, as in this Python SDK call with an existing agent and environment:

```python
pinned_session = client.beta.sessions.create(
    agent={"type": "agent", "id": agent.id, "version": 1},
    environment_id=environment.id,
)
```

This session is pinned to version 1. On Amazon Bedrock, most session samples need adjusting before use.